**Worked example: reading a Claude Managed Agents event stream**

Suppose a client has asked an agent in a Claude Managed Agents session (beta, `managed-agents-2026-04-01`) to review some code, and now wants to follow the work. It opens the session's server-sent events (SSE) stream with a GET request:

```bash
curl -N https://api.anthropic.com/v1/sessions/$SESSION_ID/events/stream \
  -H "x-api-key: $ANTHROPIC_API_KEY" \
  -H "anthropic-version: 2026-10-21" \
  -H "anthropic-beta: managed-agents-2026-04-01"
```

An example response looks like this:

```
event: session.status_running
data: {"type":"session.status_running","id":"sevt_...","processed_at":"..."}

event: agent.message
data: {"type":"agent.message","id":"sevt_...","content":[{"type":"text","text":"I'll review..."}],"processed_at":"..."}

event: session.status_idle
data: {"type":"session.status_idle","id":"sevt_...","stop_reason":{"type":"end_turn"},"processed_at":"..."}
```

Every message has two lines. The `event:` line names the event type, and the `data:` line carries JSON that repeats the name in `type` and adds an `id` beginning with `sevt_` and a `processed_at` field.

Read in order, the three messages describe one turn. First comes `session.status_running`. Next is `agent.message`, where the agent's words sit in a `content` array of blocks, here one `text` block. Last is `session.status_idle`, which includes `stop_reason`. That field is an object and not a bare string, so the value `end_turn` is found at `stop_reason.type`.

A different outcome calls for a different reaction. If the session reports `requires_action`, the agent has not finished its job. The session is waiting for the client to do one of two things: confirm a paused tool call, or supply the result of a custom tool, meaning a tool that the client runs itself.